**Q: We run Slack Enterprise Grid, and listing Claude Tag channels for one of our workspaces returns 404 even though our organization owns it. What's going on?**

That response is expected when your organization owns the workspace only through the Slack Enterprise Grid. For such a workspace, the List Slack Channels endpoint in the Claude API beta, GET `/v1/organizations/claude_tag/slack_channels`, returns 404 until the workspace is set up. The endpoint lists the channels that are set up for Claude Tag in one Slack workspace, and for a workspace owned only through the Grid the result before setup is this 404 rather than a list.